# Timeline: one Sentry issue passing through sentry-autofix

This sequence follows an issue with the short ID `SHOP-1A` through sentry-autofix, the quickstart in anthropics/claude-quickstarts that combines Sentry with Claude Managed Agents.

**Beforehand.** Someone has created an internal integration in Sentry under Settings > Developer Settings, subscribed it to the `issue` resource, and aimed its webhook URL at a tunnel to port 3000. The integration's Client Secret has been copied to `SENTRY_CLIENT_SECRET`, because Sentry uses that secret to sign every delivery.

**The error arrives.** A new error lands in Sentry, the webhook reaches the host server, and a session starts for the issue. The host itself stores nothing; the session's metadata records which issue it is for.

**Diagnosis.** Using the Sentry MCP server, the session reads the stack trace and the root cause analysis produced by Seer, Sentry's AI feature.

**Repair.** Working in a clone of the repository, the agent reproduces the bug with a failing test and then fixes it.

**Possible interruptions.** A webhook retry does not start a second fix. Should the host restart partway through, the session's event log shows how far the fix got, and the host picks the session back up the next time the issue is delivered or you run `npm run fix` for it.

**The pull request.** It opens with a line that says `Fixes SHOP-1A`.

**Review.** You read the change and merge it.

**Resolution.** Sentry resolves the issue when a release contains the merge commit.